**Q: How much does the sandbox network mode help against prompt injection in self-hosted Claude Managed Agents on Kubernetes?**

It shrinks the set of destinations without removing all of them. A prompt injection can make an agent send data to any address its sandbox can reach, so set `egress.mode` in `cma-values.yaml` to the narrowest value in which your commands still work: `closed` when they need no network, `gateway` when they need certain hosts, and `publicInternet` only when they need the whole internet and the agents handle neither sensitive data nor untrusted content.

The setting governs only traffic from the sandbox itself. Model calls and MCP server connections originate at your server, so they function in all three modes, and an agent can still send data through them.